The application flow at claude.ai/labs-verification/attestation verifies whether you are eligible for the Claude Team plan for scientists, the discounted Claude Team subscription for academic and non-profit research groups. Anyone who wants to bring that discount to an existing Team plan must complete this flow first. Only after verification succeeds can the discounted pricing be applied to the Team plan that you manage.